Priya runs security for a company whose engineers use Claude Code through Amazon Bedrock. Her dashboard shows plenty of activity, but every row carries an opaque ID, and she can't tell which engineer ran which command.

The cause is how Claude Code authenticates. With a direct API key, or against Amazon Bedrock, Google Cloud's Agent Platform, or Microsoft Foundry, the `user.id` attribute on its OpenTelemetry events identifies only the installation. To attach the person's identity, Priya sets `OTEL_RESOURCE_ATTRIBUTES` for each user in the managed settings file. Any team attributes she wants go into that same value, next to the user's identity.

Sessions signed in to a Claude apps gateway through `/login` don't need this step, because they already include user identity.